**One shared config feeds requests to Claude Sonnet 4.6, Claude Haiku 4.5 and Claude Opus 4.5. Can I set adaptive thinking once for all three?**

No, split the config by model. Claude Haiku 4.5 and Claude Opus 4.5 have only extended thinking, so their requests keep `thinking.type` `"enabled"` and a `budget_tokens` value until you move that traffic to a model that has adaptive thinking.

Claude Sonnet 4.6 is the one to migrate. Extended thinking is deprecated there, so remove the budget, use `"adaptive"`, and set depth with `output_config.effort`.

Claude Opus 4.5 is itself a deprecated model. Anthropic's Model deprecations page lists its retirement date and replacement.